**Checking a model before moving a podcast tool**

A developer's podcast show-notes generator runs on `claude-sonnet-4-6` inside a home-made tool loop. She wants to hand the loop to hosted infrastructure without changing models the same week.

Claude Managed Agents (beta) supports `claude-sonnet-4-6`, so she can keep it by setting `model` on the agent definition. The supported models are:

- **Fable:** `claude-fable-5-2`, `claude-fable-5-1`, `claude-fable-5`
- **Mythos:** `claude-mythos-5-2`, `claude-mythos-5-1`, `claude-mythos-5`, `claude-mythos-preview`
- **Opus:** `claude-opus-5-6`, `claude-opus-5-5`, `claude-opus-5`, `claude-opus-4-8`, `claude-opus-4-7`, `claude-opus-4-6`, `claude-opus-4-5-20251101`
- **Sonnet:** `claude-sonnet-5-6`, `claude-sonnet-5-5`, `claude-sonnet-5`, `claude-sonnet-4-6`
- **Haiku:** `claude-haiku-5-5`, `claude-haiku-4-5-20251001`

In the Python SDK she creates the agent like this:

```python
agent = client.beta.agents.create(
    name="Show Notes",
    model="claude-sonnet-4-6",
    tools=[{"type": "agent_toolset_20260401"}],
)
```

Two identifiers carry a date suffix: `claude-haiku-4-5-20251001` and `claude-opus-4-5-20251101`.